**Confirming that in-app Google sign-in works**

A reply from Claude is the proof that Claude Desktop on 3P (19.28495.1 or later) is connected to Claude Models on Google Cloud (Anthropic managed) through in-app Google sign-in. That provider is the Anthropic-run Claude API with billing through Google Cloud. Getting the reply takes four steps: save the settings with **Apply Changes** and **Save & Restart**, choose **Sign in with Google Cloud** after the restart, complete the browser sign-in, and send a message. This sequence is needed because in-app sign-in is the one method that **Test connection** can't verify.